**What does "zero operator access" mean on Bedrock's `bedrock-mantle` endpoint?**

*The phrase came up in an architecture review and nobody could define it. Who is the "operator" here, and what can't they touch?*

The phrase refers to Anthropic's staff. Claude in Amazon Bedrock, the offering served on `bedrock-mantle`, runs on infrastructure that AWS manages, and Anthropic personnel have no access to that inference infrastructure. In practice, a sensitive application can be built entirely inside the AWS security boundary while still sending requests in the Messages API shape used by the Claude API. Don't confuse this offering with Claude Platform on AWS, which is the Anthropic-operated alternative.